**Mixed fleet: two Helm installs in one cluster, a stopped Docker Compose deployment, and an added host. Whose CA fingerprints do I collect for our Claude Enterprise MCP tunnel?**

The check covers every install of the tunnel. A shared cluster or host doesn't merge installs, and a stopped one still counts.

For your two Helm installs, print each fingerprint using that install's own name and cluster context. For the stopped Docker Compose deployment, work from its own deployment directory. The added host uses the CA of its first host, so it brings no separate CA.

Give the fingerprints to an Owner to compare with **Certificates** on the tunnel's page. This matters after a setup token is revoked, since CAs it added remain.